# Self-test: returning custom tool output in Claude Managed Agents (TypeScript SDK)

A session has emitted an `agent.custom_tool_use` event, meaning the agent wants the client to run one of its custom tools. The event's ID is `sevt_abc123`, and its `evaluated_permission` is `"allow"`. All calls below are beta methods of `@anthropic-ai/sdk`.

**1. What does the client do with this event?**

It runs the tool, passing `event.name` and `event.input`. Afterwards it sends a `user.custom_tool_result` with `custom_tool_use_id: event.id` and the output in a text block. The confirmation step belongs to calls marked `"ask"`.

**2. The tool returned "All 42 tests passed." Write the call that delivers it.**

```typescript
await client.beta.sessions.events.send(session.id, {
  events: [
    {
      type: "user.custom_tool_result",
      custom_tool_use_id: "sevt_abc123",
      content: [{ type: "text", text: "All 42 tests passed." }],
    },
  ],
});
```

**3. Is `custom_tool_use_id` the tool's name, the session ID or something else?**

Something else. It is the `id` of the `agent.custom_tool_use` event being answered. The session ID is the first argument to `send`.

**4. What shape does `content` have?**

It is an array of content blocks, such as `{ type: "text", text: ... }`.

**5. Which call prints the type and ID of the session's events without opening a stream?**

Polling with `list`, followed by iteration over `data`:

```typescript
const events = await client.beta.sessions.events.list(session.id);
for (const event of events.data) {
  console.log(`${event.type}: ${event.id}`);
}
```